**Onboarding checklist: before the first request to Claude Models on Google Cloud (Anthropic managed)**

This checklist is for a platform team preparing a Google Cloud project to call Claude. The offering is the Claude API as operated by Anthropic, with Google supplying three surrounding pieces: the credentials, the IAM (Identity and Access Management) access control, and billing via Google Cloud Marketplace.

**One-time setup**

- [ ] Subscribe through Google Cloud Marketplace.
- [ ] Enable the two services that the offering requires.
- [ ] Have an Anthropic organization. A Google Cloud project alone does not complete the setup.

**Access**

- [ ] Grant access using this platform's IAM roles, which are `roles/claude.viewer`, `roles/claude.user` and `roles/claude.admin`.
- [ ] Keep these apart from Google's own roles for Vertex AI. Those belong to Vertex AI, a different offering that Google operates.

**SDKs**

- [ ] Record that the SDK clients for this platform are in beta.
- [ ] Install the latest release of the SDK in every language the team uses.
- [ ] Review existing request code before upgrading. The newest major SDK versions send API version `2026-10-21`, and that version refuses some requests that older code produces, so code written against an earlier release may need changes.

**Sign-off questions**

*Where does the bill come from?* Google Cloud Marketplace.

*Who operates the API that answers the requests?* Anthropic.

*Which credentials does application code carry?* Google credentials, with Google Cloud IAM determining what they permit.